The Claude API's Add Workspace To Service Account endpoint (`POST /v1/organizations/service_accounts/{service_account_id}/workspaces`) also handles a service account that is already an explicit member of the target workspace. In that case, the existing `workspace_role` is replaced with the value supplied in the request. For example, sending `"workspace_developer"` for an explicit member that holds `"workspace_admin"` leaves it with `"workspace_developer"`.